An IT administrator testing a colleague's document server wonders why harmless lookups are handled as cautiously as deletions. The colleague set no metadata about what each tool does.

The tool-design reference in the `build-mcp-server` skill (`mcp-server-dev` plugin) describes MCP tool annotations as hints the host uses for UX. All of them default to unset, and in that case the host assumes the worst case. It lists four. `readOnlyHint: true` means no side effects, and the host may auto-approve the call. `destructiveHint: true` means the tool deletes or overwrites, which brings a confirmation dialog. `idempotentHint: true` means the call is safe to retry, so the host may retry on a transient error. `openWorldHint: true` means the tool talks to the external world, such as the web or APIs, and the host may show a network indicator.

She asks for `readOnlyHint: true` on the lookups and `destructiveHint: true` on the deletions.